The manager of a small architecture practice comes back from three days away to a pile of unread mail. He wants help sorting it but doesn't want replies going out that he hasn't seen.

The inbox triage use case in Anthropic's Claude Cowork product guide fits. Its example prompt asks Claude Cowork to go through unread Gmail from the last 72 hours and label each thread "needs a response today," "can wait a week," "FYI only," or "escalate to [exec]." For each thread in the first group, it requests a two-sentence reply in a separate file for review, and it ends with "Don't send anything — just draft."

He gets back a triage summary plus a file of draft replies. The guide states that Claude Cowork will never send email on the user's behalf without explicit confirmation on each send.